EFS status information, as a platform uses it for customers on Anthropic's Enterprise Frontier Safeguards (EFS), comes in three parts. Status values are the first, such as `rejected` in `programs.efs.status` on a customer's user profile. Features are the second, and a feature that the platform relies on can read `inactive`. The change event is the third: `user_profile.program_status_updated`, delivered through organization webhooks, which are available only on Claude Platform. Because the event doesn't report every change, scheduled checks of the user profile remain necessary.